Years ago someone shaded entire columns of Hana's inventory workbook down to the bottom of the sheet. She has been clearing the fills by hand so that Claude for M365 will respond faster in Excel, and it is slow going.

Excel can do this cleanup for her: Review, Check Performance removes formatting from empty cells. Formatting on empty cells moves a sheet's last cell, so the sheet counts as larger than its data, and a smaller used range shortens each step Office runs for Claude.

Hana should save a copy of the workbook before running it. Check Performance strips formatting from any cell that looks empty, and that includes cells used for pixel art. The little warehouse logo a coworker drew by coloring blank cells on the cover sheet would be wiped along with the stray shading.